**What does "retention period" mean for our safety data bucket?**

*A colleague keeps saying "retention period" when we talk about Enterprise Frontier Safeguards. I nodded along, but honestly, what's being retained, where, and for how long?*

The term applies to Sealed Safety Data, which is your prompts, responses, and model reasoning, encrypted in Anthropic's format and used for automated safety monitoring. Enterprise Frontier Safeguards (EFS), currently in beta, requires this data to go into a bucket in your own cloud account. It stays in that bucket for a limited number of days after you send the request. That span of days is the retention period, and it is up to 28 days. Treat 28 as the upper bound of the period, since the wording is "up to."